**`--output-format=stream-json` in Claude Code print mode**

`--output-format=stream-json` was the option that brought streaming output to Claude Code's print mode. It was added in version 0.2.66, released on April 17, 2025. Print mode is the non-interactive mode selected with the `-p` flag, and the two were combined like this:

```bash
claude -p --output-format=stream-json
```